`failed.Error.Error.Type.Raw()` is the expression that reads the error type of a failed request in the Claude Message Batches API from C#. The variable `failed` comes from `item.Result.TryPickErrored(out var failed)`, which returns true for an errored result in the Anthropic C# SDK. The repeated `.Error.Error` is intentional and belongs in the path exactly as written.

```csharp
if (item.Result.TryPickErrored(out var failed))
{
    Console.WriteLine($"{item.CustomID}: {failed.Error.Error.Type.Raw()}");
}
```